**Counted by organization, owned by workspace**

Switching workspaces in the Claude Console sidebar changes where your next MCP tunnel lands, but it does not give you a fresh allowance. Placement follows the workspace picker's selection at creation time because tunnels are workspace-scoped. The quantity is governed by Anthropic's organization-level limit of 10 active MCP tunnels. These tunnels, which route traffic to MCP servers in your private network, are a research preview feature of Claude Platform.